**Surely reasoning only matters for math-style questions? My Claude Opus 5 order-lookup bot just calls tools, so removing thinking should cost nothing.**

It can cost you reliability in tool use. When thinking is off on the Claude Messages API (on Claude Opus 5, `thinking.type` set to `"disabled"` at `high` effort or lower), two failures become possible. Claude Opus 5 can skip a tool call that it needs, or it can write the tool call as plain text.

Turning off thinking saves time and tokens on short, routine tasks and lowers quality on tasks with several steps. For a bot that chains lookups, lower the effort first, because the model can then still think about the rare hard request.